**Can the package infer features from a model ID?**

*I've got a Claude model ID my installed package version doesn't know. Won't it work out what the model supports from the name?*

It won't, and that is deliberate: Claude for Foundation Models (Swift, beta, OS 27) has no shorthand that guesses capabilities. The package chooses request fields from declared capabilities, and a field the model rejects causes a hard error. For an ID that isn't compiled in as a constant, describe the model with `ClaudeModel(id:capabilities:)` and pass the result as `name:`.

```swift
let model = ClaudeModel(
  id: "claude-experimental-x",
  capabilities: .init(samplingParams: false, effortLevels: [.low, .high])
)
ClaudeLanguageModel(name: model, auth: auth)
```

This example declares no sampling parameters and two effort levels, `low` and `high`. Declare what your model actually accepts.